**Where BM25 works best**

BM25 (Best Match 25) is a lexical search algorithm, meaning that it finds exact term matches through classic text search. According to Claude Academy's course "Building with the Claude API", it works especially well for technical terms, IDs and specific phrases. The incident ID "INC-2023-Q4-011" is the course's example of such a term in a RAG (retrieval-augmented generation) pipeline.